A travel startup wants to replace its hand-written agent loop for itinerary planning with Managed Agents on Claude Sonnet 5.5. The planner must keep using Claude's reasoning from earlier turns. The current loop calls Claude Models on Google Cloud (Google managed), and the founder asks whether it can stay there.

What carries the reasoning rules is preserved thinking, which determines the earlier-turn thinking blocks a model can use. With Managed Agents, it is listed as available on three platforms: the Claude API, Claude Models on Google Cloud (Anthropic managed), and Claude Platform on AWS. Both Amazon Bedrock offerings, Claude Models on Google Cloud (Google managed), and both Microsoft Foundry hostings list it for the Messages API only.

The startup can keep its own loop on the Messages API where it is, or pick one of the three platforms. All three list Claude Sonnet 5.5 under Managed Agents.